**Q: I'm filling in the settings for Claude Managed Agents sandboxes on Kubernetes and need my cluster's API endpoint address. How do I look it up on GKE and on EKS?**

The address goes in the `cma-sandboxes` Helm chart's `egress.clusterCIDRs` list as a `/32`, which keeps sandboxes off the endpoint. On GKE, this command prints the address itself:

```sh
gcloud container clusters describe CLUSTER --format 'value(endpoint)'
```

EKS takes one more step, because its command prints a URL:

```sh
aws eks describe-cluster --name CLUSTER --query cluster.endpoint
```

Resolve the host name in that URL and put each address it resolves to in the list. In both commands, `CLUSTER` stands for your cluster's name.